At a ferry operator, the service that publishes SPIRE signing keys for the delay-announcement writer runs on a node with no route to SPIRE Server. An engineer keeps it alive with a hand-built tunnel that forwards the Server's socket, and the tunnel keeps dropping.

The tunnel can go. That service, the SPIRE OIDC Discovery Provider, is what Anthropic reads for `discovery`-mode Workload Identity Federation with the Claude API, and it has two ways to obtain its bundle. A `server_api` block connects to SPIRE Server's API socket, which is privileged. A `workload_api` block gets the bundle through a SPIRE Agent's Workload API instead.

The second fits a provider on a node that cannot reach the Server, and also one that should not have Server API access. The engineer replaces `server_api` with `workload_api` and sets its `socket_path` and `trust_domain`.